Reasoning after user turns is something Claude Opus 4.8 does more of in interactive coding settings, where a user and the agent exchange multiple turns. In long sessions of that kind it can improve long-horizon coherence (staying consistent over an extended task), instruction following, and coding capabilities. The trade-off is cost, since the additional reasoning comes with more token usage.